The Economist - Graphs, a plugin in the Claude marketplace, covers President Trump's popularity at two geographic levels, national and state, according to its listing. The same listing says information is also available on various issues, and it names the economy, health care and immigration among them. The data comes from The Economist's Trump tracker.